cloudflared, which makes the outbound connection to the tunnel edge in a Claude Platform MCP tunnel stack (research preview), needs a local target for requests. Without one, it logs `No ingress rules were defined` and the caller sees HTTP 500. The fix is two additions to the cloudflared service:

```
--url http://localhost:8080
network_mode: "service:mcp-proxy"
```